Serious vulnerabilities that went unnoticed for years, by traditional tooling and by human reviewers alike, can already be found by AI models, Anthropic says. From this the company concluded that offense accelerated by AI should not be treated as something still to come. The argument appeared in Anthropic's article of May 27, 2026, "Zero Trust for AI agents."